**Annotated terminal session: fixing a wrong click in the workspace picker**

Kwame is setting up `ant`, the Claude API's command-line tool, with a profile (a named, stored login) for his team's billing workspace.

```sh
ant profile set workspace_id wrkspc_01... --profile billing
```

*Note 1.* This is the wrong first step. No `billing` profile exists, and `ant profile set` only edits config keys, such as `workspace_id`, `base_url` or `organization_id`, on a profile that is already there. Creation happens at login.

```sh
ant auth login --profile billing
```

*Note 2.* The profile now exists. With no workspace ID on the command line, the browser asks him to pick an organization and workspace, and he clicks the wrong workspace.

```sh
ant auth status
```

*Note 3.* This is the command for credential questions. It reports which credential source won and which workspace is active, and the workspace it shows isn't billing.

```sh
ant profile set workspace_id wrkspc_01... --profile billing
```

*Note 4.* The edit now has a profile to act on, but it changes config only. The token issued at the earlier login stays bound to the workspace he clicked. A token for the new target comes from logging in again under the same profile.

```sh
ant auth login --profile billing --workspace-id wrkspc_01...
ant auth status
```

*Note 5.* Passing `--workspace-id` binds the profile directly to that workspace and skips the picker. Had Kwame opened with this command, it would have created the profile and bound it correctly in one step. The closing status check confirms that the profile is the winning source and that the workspace is right.